**The SSH server's log and Claude Desktop logins**

The SSH server's log on a remote machine is where an administrator finds out who connected through Claude Desktop SSH sessions, the sessions that run Claude Code on that machine. Read the log on the remote machine itself. A login from Claude Desktop looks like a login from a terminal there, so a Desktop user's entries appear in the same form as entries from someone who connected with a terminal.